Content workflows are one of the key capabilities of the AthenaHQ plugin for Claude. They apply to briefs, drafts and content, and they support seven actions: create, revise, approve, publish, move, restore and delete. AthenaHQ, the platform behind the plugin, measures and improves how brands appear across AI answer engines, and these workflows are available to its authorized users.